A user might paste a link and ask what the page says, or ask about an event that happened after Claude's training cutoff. In both cases a Claude API application can let Claude submit the URL or a query, have Anthropic execute it, and receive results with citations. The same route serves news and recently published docs, and the developer's code does not run the request. The server-side tools behind this are web fetch and web search.